# How an SSH remote session in Claude Desktop lives through a disconnect

An SSH remote session splits the work between two machines. Claude Desktop runs on the user's device, while the Claude Code engine runs on the SSH host. Because of this split, Claude can go on working when the device sleeps, when the SSH link drops, and when Claude Desktop is closed.

## From working to idle

A *turn* is Claude's work until it finishes responding. After Claude Desktop disconnects, the engine carries the current turn to its end or stops at a permission prompt, and then it idles. An idle engine has not shut down: it can begin another turn by itself, for instance when a `/loop` task comes due or a background command finishes.

## Scheduling tools are fixed when the engine starts

The `scheduledTasksEnabled` setting affects one of those triggers. An engine launched while the setting is `false` receives none of Claude Code's scheduling tools, which leaves `/loop` unable to schedule work. Two limits apply. An engine that was already running holds on to the tools until Claude Desktop replaces it, and other events, such as a background command ending, can still start a turn.

## Where the output goes

During the disconnect, the remote server stores each running engine's most recent output in a 16 MiB buffer. On a Linux or macOS host, a Claude Desktop app that stayed open rejoins the running engine once it reconnects. When the app can't load the whole conversation, the session displays "Some output produced while you were disconnected may be missing here."